After mailing a demand letter to a landlord, a clinic student wants to tell his client what happened without alarming her or burying her in detail. The client-letter skill in the legal-clinic plugin of Anthropic's claude-for-legal repository gives him a fixed shape in its brief status update template: one line on what happened, one "What's next" line, a reassurance that the client need do nothing now, and a sign-off identifying him and his supervising attorney.

```markdown
Dear [Client],

Quick update: [one-line what happened — "We filed your answer with the court
on [date]" / "We sent the demand letter to your landlord on [date]"].

**What's next:** [one line — "We're waiting for their response" / "The court
will schedule a hearing and let us know the date"].

You don't need to do anything right now. We'll let you know when we do.

[Student name]
Law Student, Certified Legal Intern
Under the supervision of [Supervising Attorney]
[Clinic name] | [phone] | [hours]
```

He fills the brackets, conforms the sign-off to his jurisdiction's student practice rule, and gets supervisor approval before sending.